A freight company's Java dispatch tool summarizes driver notes with Claude. The company now wants those calls to go through its cloud provider, and the developer wonders whether the dependency already in the build has to be swapped for a different one.

The Anthropic Java SDK handles cloud platforms through an additional artifact. `anthropic-java` stays in the build, and the artifact matching the platform is added beside it at the same version. The options are `anthropic-java-vertex`, `anthropic-java-bedrock`, `anthropic-java-foundry`, `anthropic-java-aws` (Claude Platform on AWS) and `anthropic-java-google-cloud` (beta, for Claude Models on Google Cloud, Anthropic managed). For Bedrock in Gradle, the pair looks like this:

```groovy
implementation("com.anthropic:anthropic-java:3.24.0")
implementation("com.anthropic:anthropic-java-bedrock:3.24.0")
```

When the developer later changes the version of one line, the other line gets the same number.